An elevator-maintenance firm has a C# dispatch console and a Go background worker, and both need the complete list of people in its Anthropic organization. The developer tries to share one mental template between them and gets the method name wrong in Go.

The template is half right. In the C# and Go SDKs, the Admin API (Claude Platform's API for managing members, workspaces and keys) has the same capitalized path, `client.Beta.Organization.Users`. After that point the languages diverge.

C# calls `client.Beta.Organization.Users.List(new() { Limit = 10 })` and walks the resulting `page` across all pages with `await foreach (var u in page.Paginate())`.

Go picks automatic paging through the method itself, `ListAutoPaging(ctx, params)`, then advances with `.Next()` and reads each member with `.Current()`:

```go
users := client.Beta.Organization.Users.ListAutoPaging(ctx, params)
for users.Next() {
	user := users.Current() // ...
}
if err := users.Err(); err != nil { /* handle */ }
```